**Worked example: one proposal and a March MCP release**

Suppose a Working Group (WG) hopes to land a Standards Track SEP (a numbered Model Context Protocol proposal) in a late-March specification release. The timings come from SEP-3398, the MCP release cycle proposal accepted on 2026-10-14. The months shown are approximate, since the published release calendar sets the real deadlines.

**Late July, 8 months out.** Planning opens, and the release managers, who coordinate the cycle, publish its exact milestone dates and cutoff times. The WG copies these into its own schedule.

**Late July to late September.** The Core Maintainers (CMs) propose a roadmap and collect feedback from maintainers and WGs. Planning also identifies dependencies across WGs and SDKs, and the published priorities look six to twelve months ahead. The WG's topic makes the roadmap. That earns review priority only: the SEP could still fail to be accepted or miss the March release.

**Late September, 6 months out.** Planning ends and the CM review window opens. The WG had submitted its SEP to the review queue in August, which is allowed because submissions are accepted all year, but scheduled pre-reviews and formal reviews happen inside the window. The same window serves Extensions Track, Process and Informational SEPs.

**Mid-January, 2.5 months out.** Soft freeze closes the window.

**January to March.** The WG starts a second idea aimed at September. Drafting, prototyping, community feedback and internal review all carry on, yet the specification change itself stays in a proposal branch or PR until the March release is published.